A single-cell analyst loses time whenever a large dataset has to be read in again for one more question, and she dislikes tools that produce plots nobody has looked at. Claude Science addresses both complaints with persistent kernels.

A kernel is the running Python or R process that holds an analysis. In Claude Science, agents load a dataset into a persistent kernel once, and from then on they explore it rather than re-load it. Variables, dataframes and loaded models stay in memory across the whole analysis.

Agents also see their own plots. Every figure generated is fed back into the agent's context, so it runs quality control (QC) on its own output. Anthropic's example matches her work: the agent spots the outlier cluster in its own UMAP plot and filters it before moving on.